**Q: Anthropic Java SDK, results endpoint: first version with support?**

That was 0.1.0-alpha.9, released on 2025-01-22. This alpha of the Anthropic Java SDK had two client features. One was support for the results endpoint. The other made message roundtripping more robust. No breaking changes were listed for it, unlike the alphas on either side: 0.1.0-alpha.7 (2025-01-14) switched query params objects to `QueryParams`, and 0.1.0-alpha.10 (2025-01-29) changed union variant method and variable names. If you are upgrading from an earlier alpha to get the results endpoint, check whether your path crosses either of those two breaking releases.